**Q: Vendor statement and my ledger don't line up. How does ap-processor in Anthropic's small-business plugin read the differences?**

The skill has Claude reconcile the statement's open items against what is in the ledger, and it reads three patterns differently:

- **On the statement, not in the books:** This is read as a bill the owner never received. The step is to ask the vendor for a copy.
- **In the books, not on the statement:** The item is often already paid and applied. The step is to confirm before chasing.
- **Amounts disagree:** A credit memo or a partial payment is usually the reason.

The second and third readings are likely explanations rather than certainties, as the words "often" and "usually" indicate.